A stop request to a Claude Managed Agents session can succeed without error and still leave no trace: no stored event, no change of state, and no "interrupted" mark on an active outcome (a rubric-graded loop). This happens when the session has reached its budget and paused with `budget_reached`. In that state the platform accepts a `user.interrupt` and disregards it.